A top-level `cache_control` field (automatic caching) can collide with an explicit `cache_control` on the final block of a Claude Messages API request. The result depends on the TTL, the cache entry's lifetime. If both specify the same TTL, automatic caching is a no-op and adds nothing. If they differ, for example the default 5 minutes at the top level and `"ttl": "1h"` on the last block, the request fails with a 400 error.